A game studio feeds Claude's dialogue into its own engine, reading the streamed response through a hand-written handler. The programmer needs to know when to open a speech bubble, when to close it, and when to let the player move again. So far he has guessed from a few captured logs.

The order is fixed. Every Claude Messages API stream (requested with `"stream": true`) follows this flow of server-sent events:

1. `message_start` delivers a `Message` object whose `content` is empty.
2. A series of content blocks follows. Each has `content_block_start`, one or more `content_block_delta` events, and `content_block_stop`.
3. One or more `message_delta` events report top-level changes to the final `Message` object.
4. `message_stop` comes last.

A text block's start and stop events can open and close a bubble. Because more blocks may follow a `content_block_stop`, control returns to the player at `message_stop`.